`expires_at` is the server-assigned expiry on an invite to a Claude Enterprise organization. Creating the invite through the Admin API sends an invitation email, and the invite reads as `pending` from then on. If the recipient accepts, it changes to `accepted` and the person becomes a member. If `expires_at` passes first, it reads as `expired`. Invites are not the sole way in, because people can also join through the organization's single sign-on where it is configured.